**Q: We hardcoded token limits for each Claude model in a constants file, and it went stale when we added Claude Opus 5.6. Better approach?**

Query the Models API. It is the part of the Claude API that lets code look up a Claude model's limits and capabilities, so your application can fetch those details rather than depend on numbers someone typed in by hand. The reference is at https://platform.claude.com/docs/en/api/models/list.

To patch the constants file today, Claude Opus 5.6 (`claude-opus-5-6`) has a context window of 1M tokens and a maximum output of 128K tokens on the synchronous Messages API. For the longer-term fix, read the Models API reference and replace the hand-maintained values with a lookup.